Claude Haiku 5.5 needs 286 tokens for the tool use system prompt when `tool_choice` is `auto` or `none`, and 406 tokens when it is `any` or `tool`. The Claude API includes this prompt automatically to enable tool use, and the counts assume that at least one tool is provided. Both figures are lower than those of Claude Haiku 4.5, which needs 496 tokens with `auto` or `none` and 588 with `any` or `tool`.